Anthropic, PBC and those who receive software it distributes may reproduce a contribution to the Anthropic Terraform project, prepare derivative works of it, publicly display and publicly perform it, sublicense it, and distribute it, with the rights extending to such derivative works. The contributor grants this permission, subject to the agreement's terms, as a copyright license that is perpetual, worldwide, non-exclusive, no-charge, royalty-free, and irrevocable. The grant is section 2 of the project's Individual Contributor License Agreement (CLA) v2.2.